While debugging her patch to Anthropic's Rust SDK, a developer sees one header go out twice and another lose the caller's entries. Her patch also has a loop that tries again after a failure, and she isn't sure which failures qualify. The anthropic-sdk-rust CLAUDE.md settles both questions.

Headers are treated by kind. A header that holds a list is appended to and de-duplicated, not overwritten. A header that holds one value is replaced, not appended to, so that it is never sent twice.

For retries, a loop in a helper (hand-written public code built on the generated client) follows the client's rules. The statuses 408, 409, 429 and 5xx are retryable, delays have jitter, and delays are capped.